Formatting, tone and content gathering for a company's internal writing are set by guideline files, under a process that Anthropic wrote for Claude. Following the instructions in the chosen file is the last of three steps. Before that, Claude is told to work out from the request what type of communication is wanted, and then to load the guideline file for that type from an `examples/` directory. The process applies to any internal communication, and it belongs to internal-comms, a skill (a folder of instructions and resources that Claude loads) in the anthropics/skills repository on GitHub.